A travel-booking company has Azure services written in several languages. The Python team already calls the Claude API with Microsoft Entra tokens in place of stored keys, and the Go and Java teams cannot find the same setting name in their SDKs.

The feature is Workload Identity Federation, and the option that supplies the identity token has a different name in each Anthropic SDK:

| Language | Option |
| --- | --- |
| Python | `identity_token_provider` |
| TypeScript | `identityTokenProvider` |
| PHP | `identityProvider` |
| C# | `IdentityTokenProvider` |
| Go | `option.WithFederationTokenProvider()` |
| Java | `IdentityTokenConfig` |
| Rust | `.identity_token()` |

The Go team therefore uses `option.WithFederationTokenProvider()` and the Java team uses `IdentityTokenConfig`. Once the option is supplied, the SDK exchanges the Entra token for an Anthropic access token and handles refreshes. Where the option takes a token provider, the SDK invokes it again at each refresh.